UserTesting's plugin for Claude is operated through natural language. According to its Claude marketplace listing, a user can ask for three kinds of work in ordinary words: generating a test plan, configuring and launching a test, and retrieving results. All three happen from the AI chat interface, so the steps from planning a test to reading its results stay in the same place.